**Q: Labor rate changed. Do I have to redo the whole Claude for Manufacturing onboarding?**

No. Say *"update our labour rate"* and the plugin re-runs step 10 of its `onboarding` skill for that single rate. You see the current state next to the proposed value, and nothing happens until you say yes. Then only that line of the rates file is rewritten, and the rates page is saved again. To remove values instead of changing them, say *"clear our rates"*, which returns the rates you name to **not set** after the same yes.